**Sending users to a URL has been part of MCP elicitation from the start and is frozen now, right?**

Neither part is correct. URL mode elicitation, which lets a Model Context Protocol (MCP) server direct a user to an external URL for an interaction that must not pass through the client, arrived in the `2025-11-25` version of the MCP specification. It is also not settled for good: specification version 2026-07-28 still carries the caution that its design and implementation may change in future protocol revisions.

If you build a server or client on URL mode, note which specification version you implemented, and treat the current request shape and flow as something a later revision could alter.